A solutions architect at a manufacturing firm is reviewing a mid-2024 proposal to adopt Claude. The team wanted to feed in very long equipment manuals, connect to their maintenance scheduling software, and send more than plain text. He needs to know which features the proposal could have relied on.

A reference answer in the evaluation set of the Claude Cookbook's Retrieval Augmented Generation guide (published July 2, 2024) listed Claude's enterprise capabilities at the time:

- a 200K token context window, which suited the long manuals
- tool use for integrating with specialized applications, such as the scheduling software
- multimodal input, meaning input beyond text alone
- enterprise-grade security and data handling for sensitive information

The list describes older models, from the period when the guide's recorded run used Claude 3 Haiku and Claude 3.5 Sonnet, so his review should treat it as a July 2024 snapshot.